**Exercise set: reading tool permissions in Claude Managed Agents**

On tool-use events in Claude Managed Agents, `evaluated_permission` gives the outcome of the permission check, and `evaluation` names the policy. Under the `auto` policy, the server evaluates each call.

**1.** Which built-in tools does this entry in the `tools` array enable?

```json
{
  "type": "agent_toolset_20260401",
  "default_config": { "enabled": false, "permission_policy": { "type": "auto" } },
  "configs": [
    { "name": "bash", "enabled": true },
    { "name": "read", "enabled": true }
  ]
}
```

**2.** A `read` call's event has top-level `"allow"` and `evaluation: {"type": "auto", "evaluated_permission": {"type": "allow"}}`. Is the file still unread?

**3.** Did this command delete the directory?

```json
{
  "type": "agent.tool_use",
  "id": "sevt_01pqr...",
  "name": "bash",
  "input": { "command": "rm -rf /workspace/reports" },
  "evaluated_permission": "deny",
  "evaluation": {
    "type": "auto",
    "evaluated_permission": { "type": "deny", "reason_code": "high_risk" }
  },
  "processed_at": "2026-03-25T14:05:12Z"
}
```

**4.** An `agent.custom_tool_use` event arrives with `evaluated_permission: "allow"`. Has the tool executed?

**Answers**

1. Only `bash` and `read`. Setting `enabled: false` in `default_config` turns every tool off, and each `configs` entry opts one back in.
2. No. The server determined that the call was safe, and it ran.
3. No. The `high_risk` code shows that the server evaluated the call as high-risk and denied it, so the tool did not run. The agent receives an error tool result, the session continues, and the client cannot override the denial.
4. No. For a custom tool, `"allow"` hands the call to your application, which runs it and returns a `user.custom_tool_result` event. The same value that meant "already ran" in question 2 means "yours to run" here.